# Worked example: documenting a checkout redesign with Claude Code in Chrome

A developer on a Team plan, signed in to Claude Code with `/login` and running the Claude in Chrome extension (1.0.36 or later), wants to show teammates a new checkout flow.

**The tools are missing at first.** She asks for a screenshot in her CLI session, and Claude replies that its `mcp__claude-in-chrome__*` browser tools aren't available. She runs `/chrome` and reads the `Status` line, which says "Turned off in /mcp". The fix for that value is to run `/mcp`, select `claude-in-chrome`, and select **Enable**. Had the line read "Not connected", she would have picked "Reconnect extension" in the `/chrome` menu. For "Not enabled in this session", she would have picked the same option and then followed the message shown under the menu.

**A still image.** Her next prompt is:

```text
Take a screenshot of the checkout page and save it to disk
```

Claude saves the picture as a file and reports where it is.

**A recording.** She then asks for a GIF of the flow, from adding an item to the cart through to the confirmation page. Claude records the interactions and saves them as a GIF file. Because she was logged in to the store, the frames can show account details, so she reviews the recording before sharing it beyond her team.

**The written update.** Her team's status page is a Google Doc:

```text
Draft a project update based on the recent commits and add it to my
Google Doc at docs.google.com/document/d/abc123
```

No API setup is involved. Claude opens the doc in the browser, clicks into the editor, and types the update.